A tabletop role-playing tool writes monster descriptions word by word on the player's screen. Its developer now wants to pre-generate a whole bestiary overnight at lower cost, and starts by copying the request settings from the live feature.

The overnight job belongs on the Message Batches API, which handles Messages API requests asynchronously at half price, but the copied settings need pruning. A request inside a batch can't set `stream`, `speed` or `fallbacks`, and it can't set `max_tokens: 0`. Async tools (the wait tool, or `status` on a `tool_result`) are ruled out as well. In TypeScript, a valid entry leaves those fields out and gives `max_tokens` a nonzero value:

```typescript
{
  custom_id: "bog-troll",
  params: {
    model: "claude-opus-5-6",
    max_tokens: 16000,
    messages: [{ role: "user", content: "Describe a bog troll" }],
  },
}
```

The descriptions are then read from the batch's results after processing has ended.